A Claude tab message can stay on disk for up to 37 days in Claude Desktop on third-party (3P) version 20.10192.0 or later, sometimes even once its task has been deleted. This applies to messages that failed to send or that were still unread by Claude when the app quit. In earlier versions the retention is about a week at most, lasting until the user sends or discards the message. The message's text and file paths are in `Local Storage/`, and from version 20.3155.0 its pictures can be in `IndexedDB/`, both within the application-data directory.